**Include in token scope** is a switch on the **Settings** tab of a Keycloak client scope, and it is turned on for every MCP server scope in a realm for self-hosted Claude Managed Agents. The **Mappers** tab of the same client scope gets an **Audience** mapper with the MCP server's URL in **Included Custom Audience**. Realms that have an introspection client, a second client added when the MCP server introspects tokens, need another **Audience** mapper with that client in **Included Client Audience**.